Moving a Java parking-permit portal from Gradle to Maven, a city contractor has to translate the dependency lines for its Claude integration, which calls Claude Opus 4.6 on Amazon Bedrock's `bedrock-runtime` endpoint.

The Anthropic Java SDK needs two artifacts for Bedrock, both held at major version 2. That is the last major version before API version `2026-10-21`, which Claude models numbered 4.6 or lower don't support on Bedrock and which can cause a 400 error. The Gradle form he is replacing looks like this:

```groovy
implementation("com.anthropic:anthropic-java:2.+")
implementation("com.anthropic:anthropic-java-bedrock:2.+")
```

Maven expresses the same limit as the range `[2.0.0,3.0.0)`, applied to each artifact:

```xml
<dependency>
    <groupId>com.anthropic</groupId>
    <artifactId>anthropic-java</artifactId>
    <version>[2.0.0,3.0.0)</version>
</dependency>
<dependency>
    <groupId>com.anthropic</groupId>
    <artifactId>anthropic-java-bedrock</artifactId>
    <version>[2.0.0,3.0.0)</version>
</dependency>
```